**Q: Our people keep hitting their per-person caps at our model gateway with no warning. Can Claude Desktop show them how close they are?**

Yes, under two conditions. Claude Desktop v19.56994.1 (December 22, 2026) added each person's own limits at the model gateway to Settings > Usage in third-party (3P) deployments, along with a notice when someone is near a limit.

The first condition is the sign-in method: it applies where people sign in through your identity provider or a credential helper. The second is on the gateway's side, which has to answer this request:

```
GET /api/oauth/usage
```